"Change one string and deploy" is the entire upgrade ticket for a crossword-construction app. The app calls the Claude API with Claude Opus 4.6, and the developer intends to replace the model name with `claude-opus-4-7` on Friday afternoon and leave everything else as it is.

That ticket is too small. Claude Opus 4.7, released on April 16, 2026, was not a drop-in replacement for Claude Opus 4.6, for two reasons. It shipped with an updated tokenizer, the component that splits text into tokens. It also introduced API breaking changes compared with Claude Opus 4.6.

Anthropic directed developers to its migration guides before upgrading. The developer therefore rewrites the ticket: read the migration guides first, compare the app's existing requests with the breaking changes listed there, fix what is affected, and only then point production traffic at Claude Opus 4.7.